**Request trace: four turns in `"error"` mode, with one edit found late**

This trace follows a Claude API conversation that uses preserved thinking, meaning that earlier `thinking` blocks are replayed with each request. Every request sets `prefix_mismatch_behavior` to `"error"`, the mode that rejects an edited history.

| Turn | Model | What the harness did | Result |
|---|---|---|---|
| 1 | Claude Fable 5.1 | Sent the first message | 200 |
| 2 | Claude Fable 5.1 | Appended a message | 200 |
| 3 | An older model that cannot read Claude Fable 5.1 blocks | Switched down and rewrote the first user message | 200, `model_binding_mismatch` only |
| 4 | Claude Fable 5.1 | Switched back and appended a message | 400 |

**Turn 3.** The API runs two checks on each replayed block in a fixed order. The model check asks whether the current model can read the block, and the prefix check then asks whether the history before it changed. The older model could not read the blocks from turns 1 and 2, so they were dropped at the first step and never prefix-judged. `"error"` mode therefore had nothing to reject, although the rewritten message stayed in the history.

**Turn 4.** Claude Fable 5.1 reads those blocks again, so they reach the prefix check and fail it. In `"drop_block"` mode the same turn would report `prefix_binding_mismatch` in place of the 400.

**Two findings.** The drops on turn 3 come from routing: the conversation went to a model unable to read its thinking, which is a product choice. The rewrite is an edit triggered by the switch, and only that is a harness bug. An analysis limited to turn 3 would have seen the first finding and missed the second, so scan and measure every turn of a mixed-model conversation.